**Code review: trace handling in a Python MCP server called by the Claude API**

The patch below belongs to an MCP server that both the Messages API's MCP connector and the Managed Agents MCP connector call. `start_span` and `run_tool` are the team's own helpers.

```python
def handle_tools_call(request):
    parent = request["params"]["_meta"]["traceparent"]
    with start_span("lookup_order", parent=parent):
        return run_tool(request)
```

**Keep the location.** The Claude API puts a W3C `traceparent`, the value that links a span to its parent trace, in `params._meta` of requests such as `tools/call`. On `tools/call` it references the API's MCP client span, so `lookup_order` nests beneath that span.

**Handle absence.** The lookup raises an error if the value is missing. The API includes it when the originating request carried a `traceparent` header, or when a telemetry destination (the configured OTLP endpoint for API spans) receives that request's spans. Don't count on the value when neither condition holds.

**Check the sampled flag.** The patch records a span every time. If the caller's `traceparent` header has the sampled flag off, the API emits no span for that request, yet it still sends a `traceparent` to the server with the flag preserved. Read the flag and use it to decide whether to record.

**Don't add model or connector branches.** A teammate proposed an allowlist of models. API tracing is available on all models for the Messages API and for Managed Agents, on the Claude API, Claude Platform on AWS, and Claude Models on Google Cloud (Anthropic managed). The `params._meta` mechanism works through both connectors.